After a reorganization, Gustav's marketing group changed size. He is rereading an earlier analysis of the group's Claude usage and cannot recall how many people were in the group back then. Today's directory shows only the current roster.

The count was captured when the analysis began. That analysis is a Smart Report, an aggregate look at the organization's usage, and the Compliance API logs its start as a `claude_insights_report_triggered` activity. The optional `resolved_population` number is how many accounts the directory listed under the selected groups or attribute values at the moment the report was triggered.

```
GET /v1/compliance/activities?activity_types[]=claude_insights_report_triggered
```

Gustav finds the activity with the matching `report_id` and reads the field. It is absent in two cases. A report covering the whole organization has no `resolved_population`, and neither does an event recorded before the field existed.